NumbersGame MCP's listing in the Claude marketplace makes a claim about requests that cannot be met: "Claude tells you plainly when a company's ledger or subscription tier can't answer a request, rather than guessing." The statement is the listing's own, it applies to using Claude with the plugin on QuickBooks Online or Xero books, and it names no particular Claude model version.